A developer who uploads a report, lists the stored files and later deletes the report pays nothing for those three actions. Asking Claude to summarize the report in between does cost money, since the report's content enters the Messages API request and is charged as input tokens. That split, with free file operations and token billing for content used in messages, is how the Claude Files API is priced.